**I have to file an access request before wiring attestation events into our SIEM. What credential do I ask for, and what will the connector call?**

Ask for a Compliance Access Key that covers the organization you want to monitor. It needs one of two scopes, `read:compliance_activities` or `read:org_audit`, and either one is enough.

Your connector then polls the Compliance API Activity Feed on a schedule at `GET https://api.anthropic.com/v1/compliance/activities`. It forwards each Security posture activity, a record of a change to a security control's attestation, to your security information and event management (SIEM) system as an event. Before you build, make sure the Compliance API is enabled and that your organization is one that has these activities.